**Enforcing policies for IPv4 alone isn't enough**

Picture a Kubernetes network plugin that applies network policies to IPv4 traffic but lets IPv6 pass. A self-hosted Claude Managed Agents sandbox on that cluster fails to connect to `1.1.1.1`, as intended, yet it can connect to `2606:4700:4700::1111`, and so it refuses to start. Both addresses are tried on TCP ports 53, 80, and 443 to detect internet access. This test is one of the startup checks, and it applies when `egress.mode` in `cma-values.yaml` is `closed` or `gateway`. The remedy is policy enforcement for both IP versions.